**Forever and the Claude Compliance API**

Forever uses Anthropic's Claude Compliance API to bring Claude Enterprise conversations and activity logs into its record of agent activity. With that data, security teams can see what Claude agents and chats are doing, apply their security standards, and investigate risky actions. The Compliance API is the interface on which security and compliance platforms build integrations, so that a team can monitor Claude activity within tools it already uses.